**Who can manage the place where credentials live**

A marketing-automation product onboards each new customer by storing logins for an agent to use. An onboarding service sets these up, while an inventory report merely counts what exists. The developer needs to pick a role for each.

Claude Models on Google Cloud (Anthropic managed) holds credentials in vaults and controls them with Google Cloud IAM. The onboarding service needs `roles/claude.user` or `roles/claude.admin`. Only those roles carry `vaults.create` (`POST /v1/vaults`), `vaults.update`, `vaults.archive`, `vaults.delete` (`DELETE /v1/vaults/{vault_id}`) and `vaults.verify`, the permission for checking a stored MCP OAuth credential.

The report can use `roles/claude.viewer`, because `vaults.get` and `vaults.list` are held by Viewer as well as User and Admin. That lets it call `GET /v1/vaults` and `GET /v1/vaults/{vault_id}`. Both roles are granted on the Google Cloud project.